**`fallbacks` with async tools**

`fallbacks` configures server-side fallback on the Claude Messages API, and it works with async tools within limits. The limits apply to a request with the wait tool, a running result, or a late result. Each model that you list must support async tools, or the request returns a 400 error. With the setting below, the API skips fallback models that lack support:

```json
"fallbacks": "default"
```

If that leaves no fallback model for the refusal's category, the refusal stands. A model that you fall back to on the client side must support async tools too.